A travel-booking assistant tidies its conversation history before every call: it shortens old user messages and rewrites dates in past turns. The developer also returns the model's earlier output, including its `thinking` blocks, the content blocks that carry the model's thinking. After the move to Claude Sonnet 5.6 on the Messages API, longer conversations begin to fail with 400 errors.

The tidying step is the thing to examine. When a request sends thinking blocks back to Claude Sonnet 5.6, everything that comes before those blocks must be kept unchanged, and editing those earlier turns can return a 400 error. The developer drops the shortening and date-rewriting for any content that precedes a returned thinking block. Each new request to `claude-sonnet-5-6` repeats that content exactly as it was sent before and adds the new turn at the end.